**Legacy Zero Data Retention (ZDR)** workspaces are a special case on Claude Platform during a switch to customer-owned storage under Enterprise Frontier Safeguards (EFS, in beta). Ordinarily, a workspace's Sealed Safety Data might go to Anthropic-managed storage until the change takes effect. For an existing Legacy ZDR workspace that gets its first bucket, Anthropic retains no more of that workspace's data in the meantime than it does on Legacy ZDR.